**Which `stop_reason` values let an async tool loop keep going?** *I handle `tool_use` and `end_turn`, and I'd been appending everything else to the history anyway.*

Those two are the only ones that Anthropic's async tool loop tutorial for the Claude Messages API processes further. Any other value, `max_tokens` for example, ends the loop, and that response never enters `messages`. The Python check runs before any tool call is handled or stored:

```python
if response.stop_reason not in ("tool_use", "end_turn"):
    print(f"Claude stopped early: {response.stop_reason}")
    return
```

Background calls may still be running at that moment. The tutorial's cleanup code then stops them and records a `failed` result for each. If the message reads `Claude stopped early: max_tokens`, raise `max_tokens` in the request.